**Q: Why might a platform get no Safety Cases for requests sent with a user profile ID?**

One cause is the bucket. With Enterprise Frontier Safeguards (EFS) on Claude Platform, Safety Cases for requests that carry a user profile ID reach you only if you have a bucket able to receive Transcripts and Safety Cases. Without one, you get none for those requests.

Transcripts here means readable copies of prompts and responses, which is worth telling your cloud team when they pick the bucket. The choice comes up in step 3 of the platform setup, connecting your bucket. Platforms whose customers all hold their own key and bucket skip that step.